Proposed changes that nobody made, appearing right after `terraform apply` on Claude Platform resources, count as a bug to report. The place for the report is the GitHub issue tracker of `anthropics/terraform-provider-anthropic`, the repository of the beta Anthropic Terraform provider. To look for such differences, repeat `terraform plan` when the apply finishes and confirm that it prints `No changes`.